The example output template in the DCF (discounted cash flow) command of Anthropic's financial-analysis plugin, in the anthropics/financial-services repository, uses placeholder and sample figures and splits the valuation summary into four parts. Comparable Companies Analysis gives the peer group and median EV/EBITDA and EV/Revenue with ranges. DCF Valuation (Base Case) gives implied share price, current price and implied upside. Valuation Cross-Check sets implied EV/EBITDA and P/E against peer medians and shows terminal value as a share of EV. The last part reads:

```
Key Assumptions:
- Revenue CAGR: X% (vs peer median X%)
- Terminal EBITDA Margin: X% (vs peer median X%)
- WACC: X.X%
- Terminal Growth: X.X%
```